**Second self-hosted deployment, same MCP server: reuse the Keycloak realm?**

*Both run Claude Managed Agents and both call our ticketing MCP server.*

No, create another realm. When Keycloak accepts the workload authorization grants that a self-hosted Claude Managed Agents deployment signs, it doesn't check the `resource` value, so the realm boundary has to do that job. A realm serves the agents of only one deployment and only one MCP server with one tenant. A further deployment gets its own realm, and so does a further MCP server.

The risk is clearest with servers: in a shared realm, one MCP server can get a token that another accepts. Run the full realm setup again for the new deployment.